Impel runs 400-plus Claude Enterprise seats across knowledge work and engineering, according to Anthropic's case study on the automotive AI company. Claude spread beyond engineering after Impel's engineers shared what they had been building with Claude Code. Chief of Staff Benjy Kest said, "As a company trusted by thousands of automotive dealers, we needed powerful models without compromising company or customer data," and added that Impel's InfoSec and Legal teams were particularly impressed with Anthropic.